Anthropic's claims agent is an illustrative example of Claude Platform tools working together. The agent reads the intake document from the Files API, which stores documents. It follows a skill, a folder of instructions, scripts, and templates, that encodes the team's filing procedure. It completes the submission in an insurer's web portal with the browser use tool, then saves the confirmation back as a file. Anthropic adds that code execution and web search, already generally available, fit into the same loop.